**Q: What goes in a table cell when the estate brief doesn't know the value?**

A fixed pending marker. The estate-and-tax-brief skill in Anthropic's Claude for Financial Advisors plugin says an unknown cell in its plan-versus-accounts comparison table is never blank and never guessed. An intended owner or beneficiary that the estate plan didn't supply reads "— pending estate documents". An actual titling or beneficiary that no system returned reads "— pending [system]", with the system's name filled in. When either side of a row is pending, the Match? column reads "can't compare — [the side that's missing]" and never "Yes" or "No".